**Thinking blocks across 5.1 and 5.2 model versions**

Thinking blocks, the reasoning that a model returns in Messages API responses, are compatible in one direction only. Claude Mythos 5.2 reads blocks from Claude Mythos 5.1, so a conversation moved from `claude-mythos-5-1` to `claude-mythos-5-2` retains its earlier reasoning. Claude Mythos 5.1 can't read blocks from Claude Mythos 5.2: the API drops them and the request still succeeds. Claude Fable follows the same pattern, because Claude Fable 5.1 runs without Claude Fable 5.2's blocks when a router or fallback hands it the conversation.